The binder-gauntlet skill, in Anthropic's anthropics/life-sciences repository, requires the same pipeline for controls and for designed binders. Every validation protocol is run first on positive and negative controls, and their numbers are reported beside those of the designs. The stated reason is that "A pipeline that cannot separate a known binder from a scrambled sequence is not evidence." The controls, labelled check A3, are run early and then again through each protocol the first time it is used.